`deliveryStatus.lastError` is the field in the webhook delivery status of SEP-3415, the Model Context Protocol (MCP) Events extension created 2026-10-05, that reports a delivery error. It holds a fixed category string only. It never contains raw response bodies, headers or status lines from the endpoint. The restriction defends against a response oracle, in which an attacker probes internal services through the detail of the errors that the server reports back.